**How to leave or search the view that `ant` opened**

After a list or retrieve command in a terminal, the `ant` CLI shows the Claude API response as collapsible nodes. Pressing `q` gets out of it. Before leaving, `/` finds text in the response, and the arrow keys fold nodes open or shut. This fold-and-search terminal interface, meant for large responses, is the interactive explorer. Asking for it by name takes `--format explore`:

```bash
ant models retrieve --model-id claude-opus-5-6 --format explore
```